**Q: Our nightly job reuses the same request builder as our live app, which sets `fallbacks`. The Claude API now rejects the nightly batch. How do we get it accepted and still deal with refusals?**

Take `fallbacks` out of every request in the batch, then resubmit. Server-side fallback, the beta in which the API retries a refused request on another model, doesn't apply to batches, so any request that sets the field causes this 400 `invalid_request_error` for the whole batch:

```text
requests[{index}] (custom_id='{custom_id}'): The `fallbacks` parameter is not supported for batch requests.
```

Have the builder leave the field out when it produces batch requests; your live app can go on sending it with the `server-side-fallback-2026-07-01` beta. Refusals inside the batch become your job: find the refused requests and retry them yourself.